`SELF_HOSTED_AGENT_PROXY_DISABLE_STRONG_TLS` is an environment variable of Claude Code's self-hosted Agent Proxy, and it is `false` by default. When it is `true`, the proxy uses the TLS key exchange of earlier proxy releases. That applies on both sides: with the hosts the proxy connects to and with programs running in sessions. The setting is connected with TLS failures that appear with a new or updated Agent Proxy.

```bash
export SELF_HOSTED_AGENT_PROXY_DISABLE_STRONG_TLS=true
```